**Keep the sample and the outcome check**

After an effort setting has been chosen for a Claude API application, the test requests and the check that scored them are still needed, and they stay where the report records them. They will be run again when the application moves to another model, its prompt changes substantially, or the kind of work it handles shifts. The reason is the scope of the effort curve, which is specific to the workload and also to the model.